A fitness coach wonders why it matters whether his exact lines appear in the prompt for his promo video. Surely a summary such as "speaking enthusiastically" would give the video model enough to work with?

The QuickDesign skill, part of the quickdesign plugin in anthropics/claude-plugins-community, says it would not. According to the skill, Seedance, Kling and Veo3 with native audio generate dialogue audio that matches the quoted speech in the prompt. The quote is what determines the words that are spoken. Paraphrasing the script into "speaking enthusiastically" produces ambient sounds or wrong content instead of the coach's lines.

For that reason the skill tells Claude not to strip the script. When audio generation is on, the coach's text goes into the prompt in full and inside quotation marks, in the form `The person says: "..."`.